**Q: Our Claude Enterprise organization is HIPAA-ready. What can our users import when we move to Claude Desktop on a cloud provider?**

They can't import claude.ai chats or projects. That import depends on member data export, and member data export can't be turned on in a HIPAA-ready organization.

What remains available in Claude Desktop on 3P, the name for Claude Desktop on a third-party provider, is local work. Users can still import Cowork and Claude Code sessions that are already on their computer, as long as you don't limit import to specific organizations. Setting that allowlist, `allowedOrganizationUuids` under `claudeAiImport`, turns off import from earlier local sessions.